A volunteer treasurer for a community garden uses Claude without paying for a subscription. She wants help laying out the season's spending in a spreadsheet, but she assumes that a feature like this is kept for paying customers or is still being tested.

Anthropic's announcement in the Claude changelog addresses her worry. It said that Claude Sheets is "generally available and rolling out on all plans, including Free." Claude Sheets is the feature in which Claude builds a working spreadsheet with tabs and formulas when a user asks for a tracker, budget or model in a chat.

The Free plan is named explicitly, so the treasurer's plan is covered. Because the announcement described the release as rolling out, she can ask Claude for her garden budget in any chat once the feature reaches her account.